Olumide heads customer success, and last quarter an agent promised a delivery date nobody had approved and mentioned an unannounced feature. He wants to know whether an AI drafting tool is told to watch for mistakes like these.

The /draft-response skill of Anthropic's customer-support plugin (anthropics/knowledge-work-plugins) has a quality check step that Claude is told to run before presenting a draft. Two items address Olumide's incident directly: "No commitments beyond what's authorized" and "No product roadmap details that shouldn't be shared externally". The same checklist has Claude verify that the tone matches the situation and relationship, that references to previous conversations are accurate, and that next steps and ownership are clear. Since the check comes before the draft is presented, it takes place ahead of the agent's own review.